**Command hooks run with full user permissions**

A command hook in Claude Code is a user-defined shell command, configured with `"type": "command"`, that executes automatically at a point in the session lifecycle. It runs with your full user permissions. Any file your user account can access, the hook can also access, modify or delete. Review and test every hook command before adding it to your configuration.